**Egress proxy and NetworkPolicy in the Claude Agent SDK Kubernetes tier**

The egress proxy and the Kubernetes NetworkPolicy are the two network controls in Tier 3 (Kubernetes, pod-per-session) of the Claude Agent SDK hosting cookbook in anthropics/claude-cookbooks. The policy limits an agent pod's outbound traffic to the proxy and DNS, and the proxy forwards requests to `api.anthropic.com`. Both are there because the agent runs code that the model decides to run. With the pair in place, a prompt-injected agent still can't reach arbitrary hosts, provided the cluster's CNI (its network plugin) enforces NetworkPolicy.